**How to list a project's collaborators with curl (Claude Compliance API)**

The List project collaborators endpoint of the Claude Compliance API answers the question of which users, groups and organization-wide grants are on a Claude project. These steps make a first request to it.

1. **Get the project ID.** The `project_id` path parameter takes the ID in the form that the list endpoint returns, such as `claude_proj_abc123`. Store it in the shell variable `PROJECT_ID`.

2. **Prepare the headers.** The endpoint takes an `anthropic-version` header. The `x-api-key` header is optional, and the request below leaves it out and authenticates with a bearer token read from `ANTHROPIC_COMPLIANCE_API_KEY`.

3. **Send the GET request** to `/v1/compliance/apps/projects/{project_id}/collaborators`:

```bash
curl https://api.anthropic.com/v1/compliance/apps/projects/$PROJECT_ID/collaborators \
    -H 'anthropic-version: 2026-10-21' \
    -H "Authorization: Bearer $ANTHROPIC_COMPLIANCE_API_KEY"
```

4. **Read the result.** A 200 response has this shape:

```json
{
  "data": [
    {
      "granted_at": "2019-12-27T18:11:19.117Z",
      "role": "admin",
      "type": "user",
      "user_id": "user_id"
    }
  ],
  "has_more": true,
  "next_page": "next_page"
}
```

Every object in `data` is one active role assignment on the project. The single entry shown here has `type` set to `"user"`, so it describes an individual user, identified by `user_id`, who was granted the `"admin"` role at the time in `granted_at`. The two fields beside `data` describe the rest of the list: `has_more` is `true`, so further records exist, and `next_page` holds the token for requesting them.